The `handoff` skill in Anthropic's On-Call Kit has Claude post the weekly on-call handoff as a channel message, with the full doc attached or linked. The message template has these parts: Exec summary (incident and page counts, plus anything systemic in one clause), On-call health, Intake health, Watch this week, Start here, and a Full doc link. Alongside that link sits a pointer for people new to the channel to read `ONBOARD.md`, which explains how to read a diagnosis, challenge one, or silence a routine.